**Five common misreadings of Claude Models on Google Cloud (Google managed)**

**"A 403 from Claude Opus 5.6 must be a credentials problem."** Read the error message first. If it includes `requires data sharing`, data sharing hasn't been turned on, and requests to that model keep failing until it is. Projects approved to use the model with zero data retention are exempt.

**"Data sharing is a harmless switch."** It satisfies the retention requirement for Claude Opus 5.6, but it also lets Anthropic access the prompts you send to that model and the responses it returns. Anyone who needs zero data retention should keep it off and contact their Google Cloud or Anthropic account team.

**"Logging exposes my content in the same way."** Agent Platform's request-response logging service records prompts and completions, and enabling it grants no access to your content to Google or to Anthropic. Anthropic recommends holding on to at least the most recent 30 days of logs, because they help you understand your activity and look into possible misuse.

**"Changing one model setting can't disturb another."** Logging and data sharing are separate settings, and both are changed through `setPublisherModelConfig` requests. The `updateMask` field protects whichever setting you aren't changing. Set it to `loggingConfig` when you edit logging, so that data sharing stays on. Set it to `dataSharingEnabledProvider` when you turn on data sharing, since a request without the field replaces your other settings for the model, such as logging.

**"Every Claude model here has a 1M-token window."** Only Claude 4.6 and later models and Claude Mythos Preview do. The remaining Claude models, such as Claude Haiku 4.5, have a 200k-token context window on this offering.